**Rewriting tool arguments in a Claude Code hook drops my other fields**

*I returned just the one changed parameter in `updatedInput`, expecting a merge. Now the rest are gone.*

`updatedInput` is not merged. In a `PreToolUse` hook it replaces the entire input object before the tool executes, so include unchanged fields along with modified ones. Redirecting a `Write` call needs both parameters:

```json
{
  "hookSpecificOutput": {
    "hookEventName": "PreToolUse",
    "permissionDecision": "ask",
    "updatedInput": {
      "file_path": "/path/to/file.txt",
      "content": "file content"
    }
  }
}
```

Claude Code checks permission rules against the input you return. Pair it with `"allow"` to auto-approve or `"ask"` to show the user the modified input. With `"defer"` it is ignored. If you omit `permissionDecision`, auto mode can deny the changed call. For `ExitPlanMode`, the plan content and path in it are ignored when `tool_input` has `planFilePath`.